`hooks_applied`, the initialize response field that says whether Claude Code registered the request's `hooks`, didn't exist before TypeScript Agent SDK v0.3.238. On those older releases the response never carried it. Behavior differed too: Claude Code ignored `hooks` on every repeated `initialize` request, meaning any initialize after the session's first, such as the one the SDK sends on a `reinitialize()` call.